**Tutorial: printing a live Claude reply and its token count in TypeScript**

Suppose a command-line tool should show Claude's answer as it is generated and then report how many output tokens the answer used. The Claude TypeScript SDK covers both needs with a single stream object.

**Step 1: open the stream.** Call `client.messages.stream()` with `model`, `max_tokens` and `messages`.

**Step 2: iterate over events.** A `for await` loop receives each event. The stream opens with a single `message_start`, which contains message metadata, and closes with a single `message_stop`, which marks the message as complete. The text arrives between the two.

**Step 3: ask for the assembled message.** After the loop, `await stream.finalMessage()` returns the complete message, including its `usage`.

```typescript
import Anthropic from "@anthropic-ai/sdk";

const client = new Anthropic();

const stream = client.messages.stream({
  model: "claude-opus-5-6",
  max_tokens: 64000,
  messages: [{ role: "user", content: "Explain binary search" }],
});

for await (const event of stream) {
  if (
    event.type === "content_block_delta" &&
    event.delta.type === "text_delta"
  ) {
    process.stdout.write(event.delta.text);
  }
}

const finalMessage = await stream.finalMessage();
console.log(`Tokens used: ${finalMessage.usage.output_tokens}`);
```

Streaming does not cost the program access to the whole result: the loop handles display, and `finalMessage()` supplies the finished object afterwards.

The same numbers can be seen at the event level. The `message_delta` event delivers message-level updates, namely `stop_reason` (why generation ended) and usage. A program that wants usage while still inside the loop can handle `message_delta`, whereas one that only needs a closing summary can read `finalMessage.usage.output_tokens` as shown.